A company sells an essay-feedback tool to tutoring businesses and serves Claude from its Google Cloud project. An engineer opens the storage bucket every morning to look for new review files and worries about weekends.

The company uses Enterprise Frontier Safeguards (EFS), a beta feature (Preview on Google Cloud) that stores retained prompts and responses in the platform's own Cloud Storage bucket. Pub/Sub notifications on each EFS bucket keep the team from missing a Safety Case to review or a Safety Notice. Enable Pub/Sub in the bucket's project, then create one notification per prefix:

```bash
gcloud services enable pubsub.googleapis.com --project=BUCKET_PROJECT_ID

gcloud storage buckets notifications create gs://YOUR_BUCKET \
  --topic=efs-cases --event-types=OBJECT_FINALIZE \
  --object-prefix=review-cases/ --project=BUCKET_PROJECT_ID

gcloud storage buckets notifications create gs://YOUR_BUCKET \
  --topic=efs-cases --event-types=OBJECT_FINALIZE \
  --object-prefix=review-notices/ --project=BUCKET_PROJECT_ID
```

Both commands use the `efs-cases` topic. A platform with buckets in several regions sets up both notifications on every bucket.